A full-stack engineer named Olu pastes an entire customer ticket into an AI assistant, accepts the code that comes back, and only afterward argues with his teammates about whether the work is finished. Nobody agreed in advance on what finished meant, or on which decisions should have stayed with a person.

AI Fluency for Builders, a Claude Academy course, treats this under Delegation, one of the four competencies in its 4D Framework alongside Description, Discernment and Diligence. Olu would learn to decompose a customer problem across the builder's toolkit and decide what role AI plays at each stage. He would choose what to hand to AI and what judgment to keep as his own. He would also write acceptance tests that define done before a single line of code exists. The material is in the 2-lesson module called The 4D framework for builders.